The field `evaluated_permission` carries the permission outcome of a tool call in Claude Managed Agents (beta), and its spelling depends on the SDK language. Java and PHP name it `evaluatedPermission`, while C# and Go name it `EvaluatedPermission`. In the JSON of an event, it appears in snake case, as in this `bash` call paused for approval:

```json
{
  "type": "agent.tool_use",
  "id": "sevt_01def...",
  "name": "bash",
  "input": {
    "command": "pip install -r requirements.txt"
  },
  "evaluated_permission": "ask",
  "evaluation": {
    "type": "always_ask"
  },
  "processed_at": "2026-03-25T14:01:45Z"
}
```